One idea for a tenant maintenance request router was only timed on a single Claude API request, and another never made it into the sets of tweaks tried together. The property company's developer wonders whether the chosen setup is missing something useful, or carrying something useless. A measured latency search, which weighs many speed changes on an eval, tests both worries in the same passes as the chosen result (a pass being one interleaved run of several setups over the same tasks). Going one way, every kept change is removed once. Going the other, every change left out of the combinations, and every change that has not yet met the eval, is added once. The single-request timing showed seconds only, so this addition is where that idea's effect on quality gets measured.